A market research tool keeps one long session for each client on a self-hosted Claude Managed Agents server. Within a session, the agent launches a separate multi-agent job for every competitor it studies. Ten jobs start, and the server refuses the eleventh while the first ten are still open.

Each job is a dynamic workflow run, meaning a run that starts multiple agents. The setting `workflows.max_open_runs`, with the environment variable `CMA_WORKFLOWS__MAX_OPEN_RUNS`, is the most runs that one session can have open. Once a session is at that number, the server refuses to start another run.

Raising the value won't help here. The default is `10`, which is also the maximum, so the setting can only be lowered, down to a minimum of `1`. The developer has to design the tool so that no session needs more than ten runs open together.